# Briefing: How the Brand Voice Template Captures Messages and Wording

**Subject.** Three parts of the guideline template in Tribe AI's Brand Voice plugin for Claude Cowork deal with what a company says and the words it uses.

**Messaging Framework.** This part has three components. The first is the primary value proposition, stated in one sentence and followed by the variations observed, each with its source document. The second is a set of key message pillars. The third is competitive positioning, which explains how the brand differs from named competitors and, against the status quo, why change is worth it.

Each pillar follows this format, in which the last two fields are conditional:

```markdown
1. **[Pillar Name]**
   - Core idea: [one sentence]
   - When to use: [contexts]
   - Example phrasing: "[quote]"
   - Frequency in conversations: [X]% (if transcript data available)
   - Effectiveness: [High/Medium/Low] (if outcome data available)
```

**Terminology Guide.** Individual terms are sorted into four tiers, each with its own columns:

| Tier | What is recorded for each term |
|---|---|
| Must-Use Terms | Usage, what the term replaces, an example |
| Preferred Terms | Usage, an example |
| Avoid These Terms | Reason, alternative |
| Never-Use Terms | Reason it is prohibited |

**Language That Works.** Whole phrases and exchanges are handled here, ranked by effectiveness when conversation analysis is available. Top phrases are listed with their context and an analysis of why they work. Questions that engage are listed with the outcome they typically lead to. Objection handling patterns give a common objection, the way top performers respond to it, and the reason that response works.